**Q: Blackbaud connector in Claude: only have a last name. Still searchable?**

Yes. Constituent search in the Blackbaud connector accepts a full or a partial name and looks for donors across your Raiser's Edge NXT database. For example:

```
Find all constituents named Williams in our database.
```

A search like that is handy for tracking down a donor when you know only part of the name, and for finding members of the same family. When you want one specific person, though, give Claude the donor's full name, because full names make constituent lookups more accurate.